YAML frontmatter supplies the Level 1 metadata of an Agent Skill on Claude Platform: the `name` and `description` fields.

```yaml
---
name: pdf-processing
description: Extract text and tables from PDF files, fill forms, merge documents. Use when working with PDF files or when the user mentions PDFs, forms, or document extraction.
---
```

Claude always loads these two fields at startup, whether or not the Skill ends up being used. The cost is about 100 tokens per Skill. An Agent Skill is a directory that packages instructions and optional resources, and this metadata is how Claude discovers it.